Omar is filling in an architecture overview for a gardening-advice agent that remembers what each user planted last spring. One row of his template asks whether each component falls under the arrangement where the provider retains no data, and he isn't sure what to write for the part that does the remembering.

That part is a memory store, a beta feature of Claude Managed Agents that carries information across sessions. The arrangement in his template is zero data retention (ZDR). Memory stores are not eligible for ZDR, with a single exception: self-hosted Managed Agents under Legacy ZDR.

Unless Omar's deployment is self-hosted Managed Agents under Legacy ZDR, the correct entry is "not eligible." He can add that Managed Agents sessions are stateful resources whose transcripts persist until he deletes them.